Everything at a meal-kit startup is configured through environment variables, so its developer hunted for a variable that would stop the old shared key from working on the self-hosted Claude Managed Agents server behind the menu-planning agent. There is none.

Both single sign-on settings are file-only. They belong in `compose.config.yaml` on Docker Compose, or in the Helm chart's `server.config` value on Kubernetes. `auth.issuers`, which has no default, lists the OpenID Connect issuers whose tokens the server accepts. `auth.refuse_server_api_key` defaults to `false`, and `true` makes the server refuse the server API key on every route.

```yaml
auth:
  refuse_server_api_key: true
```

Two consequences matter before the switch. The value `true` needs at least one entry in `auth.issuers`, and every admin CLI command that takes the key fails afterwards. Restart the servers to apply the edit.